To see how much code was written and deleted through Claude Code, an organization using the Claude platform's Analytics API reads two separate numbers. Lines added appear in `added_count`, while lines removed appear in `removed_count`. Each of these fields has the type `number`. The object that carries the pair is named `AnalyticsLinesOfCode`, and it describes lines of code added and removed via Claude Code.